**`memory_versions.redact` (Anthropic Python SDK, beta)**

`client.beta.memory_stores.memory_versions.redact(memory_version_id, *, memory_store_id)` redacts a memory version. The beta method calls POST /v1/memory_stores/{memory_store_id}/memory_versions/{memory_version_id}/redact and returns a `BetaManagedAgentsMemoryVersion`. Its signature holds two arguments: the ID of the version comes first, and `memory_store_id`, placed after the `*`, is keyword-only and has to be passed by name. The example uses `client` for an SDK client instance.

```python
redacted = client.beta.memory_stores.memory_versions.redact(
    memory_version_id,
    memory_store_id=memory_store_id,
)
```